**Why a domain's users can suddenly sign in to Claude without SSO**

A domain that used to insist on single sign-on may start letting its users in without it. One cause is that the domain was routed to an identity provider whose SSO an admin turned off in the setup portal, and to no other identity provider with SSO set up. In that case Require SSO switches off for the domain. Claude parent organizations enrolled in centralized management see this in the multiple identity providers beta on Enterprise plans and Claude Platform.